A comparison against `credential-exposure` that silently stops matching after an upgrade of the Anthropic Go SDK traces back to version 2.22.0 (2026-12-14). No error signals the break; the value is now spelled `credential_exposure`. That release moved the values of a plugin field from kebab-case to snake_case and made the field an enum. The field in question is `content_scan.reason`.